Some workloads return to the same cached prompt over the course of an hour, such as a review tool that asks occasional questions about one large document. Claude API prompt caching offers a 1-hour TTL (time to live) for cache entries. From the beta Rust SDK, the `anthropic` crate, request it by building the cache control with `CacheControlEphemeral::new()` and setting the TTL to `CacheControlEphemeralTtl::OneHour`.

```rust
let one_hour = CacheControlEphemeral::new().ttl(CacheControlEphemeralTtl::OneHour);
let message = client.messages().create(params.cache_control(one_hour)).await?;
```